Attaching a runbook link to a PagerDuty alert event means adding an object with `href` and `text` to the `links` array of the Events API v2 `/v2/enqueue` body. Pictures go in `images`, as objects with `src`, `href` and `alt`. The claude-tag-plugins `pagerduty-api` skill also shows `client` (its example is `My Monitoring System`) and `client_url`. All four sit at the top level, next to `routing_key`, `event_action`, `dedup_key` and `payload`.

```json
"links": [{"href": "https://...", "text": "Runbook"}]
```